**Is refusal handoff generally available anywhere?**

Every platform that offers handoff of refused turns offers it as a beta: Microsoft Foundry, both the Google managed and Anthropic managed forms of Claude Models on Google Cloud, Claude Platform on AWS, Amazon Bedrock and the Claude API. Bedrock excludes AWS GovCloud, and bedrock-runtime supports it via InvokeModel but not Converse. The Beta Services section of the Service Specific Terms applies, along with the customer's agreement with Anthropic (for example, the Commercial Terms of Service). The feature is Resumable Messages, and its header is `resumption-2026-10-08`.